An executive assistant complains that the drafts from her manager's email agent are correct but sound stiff, nothing like how he usually writes. No simple rule captures "sounds like him." Anthropic's Claude Agent SDK article describes an option called LLM as a judge: having another language model judge the agent's output based on fuzzy rules. In its example, a separate subagent, an agent with its own isolated context window, judges whether a draft's tone fits well with the user's previous messages. Anthropic attaches clear warnings. The method is generally not very robust and can have heavy latency tradeoffs, so drafts may take longer to arrive. The article says it can still be helpful for applications where any boost in performance is worth the cost, which is the trade the assistant and her developer would need to weigh.